`retries_exhausted` on an idle event does not prove that every script has ended in a Claude Managed Agents session with async tools (beta). The reason appears while scripts are open if an `exhausted` error from outside a model request comes as the server starts to run a thread again. Two situations lead to it: you have answered the last call that waited on you, or the server has resumed its work on a `running` thread. An `exhausted` error is a `session.error` event whose `retry_status` has that type.